A tab for chatting with Claude came to third-party (3P) deployments of Claude Desktop on 2026-06-16, labeled as a beta feature in version v1.13576.0. Whether this Chat tab was offered in a deployment was governed through managed configuration, the settings that administrators provision for the app. The key that controlled it was `chatTabEnabled`.